`init.sh` is an example of a setup script that Claude can write for itself during a task spanning multiple context windows. The script's job is to gracefully start servers and to run test suites and linters. Developers should encourage Claude to create convenience tools like this one, because they prevent repeated work when Claude continues the task from a fresh context window.